Three days after Ben opened a pull request, a reviewer left comments. Ben wants the Claude Code conversation in which the change was written, but he has dozens of sessions, and his spreadsheet matching sessions to pull requests is never current.

The `--from-pr` flag replaces the spreadsheet. Claude Code 2.1.27, released January 30, 2026, added it to resume sessions linked to a specific GitHub PR, identified by number or by URL. That release also began linking sessions to PRs automatically when the PR was created via `gh pr create`.

```bash
claude --from-pr 482
```

Because his pull request was opened with `gh pr create` during the session, the link already exists. Passing the PR's URL in place of the number works as well. The automatic linking was described for PRs created with `gh pr create`.